**Q: My understanding is that the Harvest plugin for Claude is read-only, just for looking things up. Is that correct?**

No, it can make changes as well as read. With the Harvest plugin for Claude, you can start and stop a timer and log or correct time, all of which change what is recorded in Harvest. You can also draft invoices from tracked work. On the reading side, the plugin lets you check a project budget, check a time report and list invoices. Any change it makes is limited to what the signed-in person's Harvest role and permissions allow.